**Q: Which Claude models for which jobs in a large code modernization?**

Anthropic's September 2026 guide "How to prepare for AI-driven code modernization projects" suggests dividing the work by difficulty. For mechanical, high-volume work, consider models like Sonnet, which the guide describes as balancing cost and capability. That suggestion covers work the certificate fully checks, the certificate being the set of conditions a change must meet to be considered correct in the target state. More intelligent models are kept for two kinds of work: the hard transformations, and the adversarial reviews that verify correctness.